**What exactly does my installed app post to our server after the Sign in with Claude callback, and should the server set a cookie?**

That depends on the client type. With a confidential client, the app sends four values to your back end: the code, the code verifier, the `nonce` and the redirect URI. The back end then exchanges the code for an ID token, validates the token, and creates or links the account (Steps 3 to 5). It returns your session in the response body, not as a cookie.

A public client, which has no client assertion, does those three steps in the app itself. Both cases apply to on-device sign-in with Sign in with Claude, a beta service.